For work on phases in Zoho Projects, Claude can call five tools. Retrieving phases is done with `getPhases`, or with `getProjectPhases` for those of a project, while `getPhaseDetail` gets the detail of a phase. A new phase is made with `createPhase` and an existing one is changed with `updatePhase`. This group of five is part of the 24 MCP (Model Context Protocol) tools in the Claude marketplace's Zoho Projects plugin.